**Asana MCP in Claude Code: auth server error mentioning DCR. Why won't it just connect by itself?**

DCR stands for Dynamic Client Registration, and Asana's V2 MCP server does not support it. As a result, the Asana plugin for Claude Code has no zero-config connect, and each user must bring their own Asana OAuth app. Auth server or DCR errors are resolved by supplying a pre-registered `--client-id` and `--client-secret` from that app when adding the server:

```bash
claude mcp add --transport http \
  --client-id YOUR_CLIENT_ID --client-secret \
  --callback-port 8080 \
  asana https://mcp.asana.com/v2/mcp
```

Replace `YOUR_CLIENT_ID` with your app's Client ID, and run the command in your terminal, where the secret is entered at a hidden prompt.